The head of support operations at a scheduling app suspects that the same calendar fault has been sent to engineering several times this year. She can't confirm it, because half the handoffs happened in quick conversations that nobody wrote down.

The last of the seven best practices in the customer-escalation skill, which ships in Anthropic's customer-support plugin, says: "Document everything — the escalation trail is valuable for pattern detection and process improvement." The escalation trail is the written record of an issue that was raised to another team. The skill gives it two uses: spotting patterns and improving the process.

Related instructions appear elsewhere in the skill. Follow-up actions include documenting all updates in the ticket for an audit trail and capturing learnings at resolution. Its escalation criteria also count patterns, such as the same issue reported by 3+ customers or a recurring issue that was supposedly fixed.